Asking for a two-hour JSON Web Token (JWT) on a Claude Tag Bundle credential fails, because 7,200 seconds is above the allowed range of 1–3,600. The Claude Tag API (beta, Claude Enterprise organizations only) responds with `400` and gives no error code. The field is `jwt_lifetime_seconds` in an `oauth2_jwt_bearer` credential, and it defaults to 300 when omitted. The same response follows when a text setting exceeds 4,096 bytes, which is the separate cap on each of `scope`, `subject`, `audience`, `issuer` and `token_endpoint`.